**Q: How long is the stats analysis part that the clinical-trial-protocol skill asks for, and what are its baseline conventions?**

Step 4 of the clinical-trial-protocol skill, in Anthropic's anthropics/healthcare repository, instructs Claude to generate protocol Section 9.4, Statistical Analyses, at about 400 lines. It marks as critical that all subsections, 9.4.1 through 9.4.9, be produced with detailed methods.

Subsection 9.4.1, the General Approach, sets the conventions. Categorical variables are summarized as n (%), a count with its percentage. Continuous variables are summarized as mean ± SD (standard deviation), median, range/IQR (interquartile range), min and max. For inference, alpha is 0.05, two-sided unless specified otherwise, and treatment effects are reported with 95% confidence intervals.